Snowflake is described, among Anthropic's tracing partners, as an agentic control plane with built-in observability and governance. It can serve as the destination for OpenTelemetry traces from the Claude API and the Anthropic SDK. Those traces cover Messages API requests, tool uses and Managed Agents sessions, and they can be sent to any platform that accepts the OpenTelemetry Protocol (OTLP), a group that includes Snowflake.